**On-call questions: deadlines for Enterprise Frontier Safeguards on Google Cloud**

These answers are for staff at a platform that runs Enterprise Frontier Safeguards (EFS) on Claude Models on Google Cloud (Google managed). EFS is in beta. It stores end customers' retained prompts and responses in the platform's Cloud Storage bucket, optionally with the platform's own encryption key.

**A file appeared in `review-cases/`. How long do we have?**
Seven calendar days. The file is a Safety Case, raised when automated review finds possible misuse, and Anthropic may take action if no response arrives in time. Investigate it, then write your response file to the same bucket as `gs://YOUR_BUCKET/review-responses/CASE_ID.json`, using the case's `id`.

**Can we answer through the Safety Cases API?**
No. That API isn't offered on the Google-managed service, so respond through the bucket.

**The case ID has no `rvc_` prefix. Is it malformed?**
That is expected, because case IDs here are UUIDs that don't begin with `rvc_`. The bucket paths also leave out the organization ID.

**The bucket became unavailable. What now?**
Restore access and notify the Anthropic account team right away. The grace period lasts 24 hours at most. Past it, requests to EFS-covered models are refused for the end customers who use that bucket. Records still unwritten after 72 hours are lost.

**The encryption key is unavailable. Is the timing the same?**
It is much tighter. In about an hour, the end customers who depend on that key can see refusals on any Claude model, and this can continue until the key is working again.